Claude for iOS subscriptions to the Pro, Max, or Ultra plan are handled and paid for directly on the iOS device. To cancel one, open the side menu in the app, tap the gear or your initials at the bottom, and tap "Billing." Select "Manage subscription" and follow the prompts for cancellation. Cancel at least 24 hours before the next billing date to avoid paying for another period.